# Troubleshooting: Claude Code denies a `cmd /c rd` command with no prompt

**Symptom.** The PowerShell tool is enabled in Claude Code, Claude runs a deletion through `cmd`, and the command is refused without a permission prompt. Changing the permission mode, even to `bypassPermissions`, makes no difference.

**Cause 1: the target is a system path.** In Claude Code v2.1.283 or later, `rd`, `rmdir`, `del`, and `erase` run through `cmd` are denied by default in every mode when they target a system path. That term covers your home directory, the filesystem root, drive roots, and the top-level directories of those roots. This command is refused for that reason:

```powershell
cmd /c rd /s /q C:\Users
```

**Cause 2: a variable makes the target look like a system path.** A PowerShell variable that comes after literal text is read as empty when Claude Code judges a `cmd` target. The command below is therefore evaluated as removing `C:\`, a drive root, and is denied:

```powershell
cmd /c rd /s /q "C:\$name"
```

**Fix.** If you want the `cmd` check gone, set `CLAUDE_CODE_DISABLE_POWERSHELL_CMD_RM_DENY=1` in the environment that launches Claude Code.

**If the variable seems to do nothing.** Check where you put it, because Claude Code ignores it in the `env` block of a settings file. Then check which command is being refused. The variable affects only the `cmd` check. `Remove-Item` aimed at a system path is denied without a prompt in every mode, with the variable set or unset.